A freelance marketing consultant rereads every line of every campaign analysis Claude drafts, with equal suspicion, and it eats the time she hoped to save. She has no feel for which parts deserve the closest look.

A lightweight evaluation helps here. As Claude Academy's Claude 101 course describes it, you take a dataset you already analyzed manually, prompt Claude to do the same analysis, compare its results with your originals, and note the patterns. The payoff is twofold. You develop intuition for working with Claude on the tasks that matter to you, and you see where to focus your review and refinement effort.

The consultant runs the comparison on a finished client campaign. Where Claude's results diverge from hers, she now knows to review more closely and to refine her prompt, while she remains accountable for checking that the whole result makes sense.